**Q: I'm new to legal tech and keep seeing the name Legora next to Claude. What does the company actually do?**

A: Legora builds software for legal teams. Anthropic's Problem Solvers page, which profiles founders building on Claude, calls it "the AI-native operating system, where legal teams can autonomously plan, execute, review, and complete complex legal work end-to-end." That description covers the whole run of a piece of legal work, from planning it through to finishing it. The co-founder and CEO is Max Junestrand, who says that interpreting law is one of the oldest jobs in the world. Anthropic describes him as approaching that role with responsibility.